**A rule on all Bash commands reaches WebSocket watching**

Denying every Bash command in Claude Code also blocks watching a WebSocket, and asking on every Bash command also puts a prompt in front of that watch. The feature affected is Monitor's WebSocket watch, changed in version 2.1.319 on November 6, 2026. After that release, running in auto mode or bypass mode, or having an allow rule on Monitor, stopped being a way past the prompt while such an ask rule was in place.